**Q: We built our own search plumbing for Claude in early 2025 because the API had nothing built in. When did that stop being true?**

May 7, 2025. On that date Anthropic launched a web search tool in the Claude API, which allowed Claude to access up-to-date information from the web. Don't confuse it with the web fetch tool, a separate feature launched in beta on September 10, 2025, which let Claude retrieve full content from specified webpages and PDF documents. If your custom plumbing existed to give Claude current information from the web, the May 2025 web search tool is the feature to compare it with.